**Q: We have Windows, Mac and Linux machines, and our MCP server launches differently on each. I assumed we need three separate Claude Desktop configurations. Is that right?**

One configuration can cover all three in a third-party (3P) deployment. Claude Desktop v4.29.0 (2026-10-27) added `platformOverrides` to local, remote and web search entries in `managedMcpServers`. It lets a single configuration give a server a different command, arguments, environment or helper on Windows, macOS and Linux.

A mistake isn't confined to the platform where you made it. An invalid value under any one platform drops the server on every device, so an invalid Linux value also removes the server from Windows and macOS computers. Check the values for each platform before you deploy.